**`WithLoadDefaultConfig` and `BedrockBackend.fromEnv()` side by side**

`bedrock.WithLoadDefaultConfig` (Go) and `BedrockBackend.fromEnv()` (Java) connect Anthropic's SDKs to Claude on Amazon Bedrock's `bedrock-runtime` endpoint through the default AWS credential provider chain. Go imports `github.com/anthropics/anthropic-sdk-go/bedrock`:

```go
client := anthropic.NewClient(
	bedrock.WithLoadDefaultConfig(context.Background()),
)
```

Java imports `com.anthropic.bedrock.backends.BedrockBackend`:

```java
AnthropicClient client = AnthropicOkHttpClient.builder()
    .backend(BedrockBackend.fromEnv())
    .build();
```

Either client selects US regional routing when the request uses the model ID `us.anthropic.claude-opus-4-6-v1`. That model, Claude Opus 4.6, doesn't support API version `2026-10-21` on Bedrock, and the latest SDK sends that version by default.